**Connecting an API that trades a signed JWT for an access token**

Some APIs, such as Salesforce, issue an access token in return for a JWT that you sign with your private key. Connecting one to Claude Tag requires an RSA private key, PEM-encoded and with no passphrase, whose first line is `---BEGIN RSA PRIVATE KEY---` or `---BEGIN PRIVATE KEY---`. That key belongs in the **Private key (PEM)** field of a custom connector whose credential type is **OAuth 2.0 JWT bearer**.